A tool added in the middle of one session does not show up on the stored agent afterwards, and the agent's version number does not move. In the Claude Managed Agents beta this follows from how mid-session edits are scoped: they belong to the session that received them and never propagate to the agent object it references. The rule covers both editable fields, `agent.tools` and `agent.mcp_servers`, whenever they are changed through `sessions.update()`. The agent resource itself has a separate update endpoint, `POST /v1/agents/{id}`.